Demotion and promotion between Claude Platform organization roles change workspace access. When an admin or billing member is demoted to user or developer, access to all workspaces is lost, except for those where the member was manually assigned a role. Promotion works the other way: a user who is raised to the admin or billing role gains automatic access to all of the organization's workspaces.